**Q: We pin an Opus model in Claude Code. When a safety flag triggers a model switch, is our pinned model the one it switches to?**

Not on the Anthropic API, as of Claude Code 2.1.284. That release changed safety-related model switches in sessions that pin an Opus model with `ANTHROPIC_DEFAULT_OPUS_MODEL` or `modelOverrides`. On the Anthropic API, the API picks the model to switch to for each kind of flag, and the pinned model is no longer what decides the target. The release notes state the change with two conditions: the session pins an Opus model in one of those two ways, and it runs on the Anthropic API.